The analysis tool, the Claude.ai feature for writing and running JavaScript, was presented by Anthropic in October 2024 as a way to get more accurate answers. Anthropic attributed the gain to the ability to process information and run code. It said this built on the coding and data skills of Claude 3.5 Sonnet, which it called state-of-the-art.